A solo founder would prefer to borrow existing automation for testing and documentation than build his own, and he asks where other developers have published theirs for Claude Code. Anthropic's plugins announcement of October 9, 2025 highlighted two community examples. Engineer Dan Ávila's plugin marketplace offers plugins for DevOps automation, documentation generation, project management, and testing suites, which covers both of the founder's needs. Engineer Seth Hobson had curated over 80 specialized sub-agents in his GitHub repository, giving developers instant access via plugins. Sub-agents are purpose-built agents for specialized development tasks, and a marketplace is a curated collection of installable plugins. The founder adds one with `/plugin marketplace add user-or-org/repo-name`, substituting the real repository, and then browses the `/plugin` menu.